# Worked example: re-pricing a Managed Agents worker thread at frontier rates

A Claude Managed Agents team pairs a Fable orchestrator with Sonnet workers, and the question is what a worker's tokens would have cost on the frontier model. The API cannot answer that counterfactual. It reports real bills through `usage.list_cost`, while a what-if needs pricing-page rates applied to token counts.

The Claude Cookbook orchestrator-pattern notebook (published July 2, 2026) lists these rates per million tokens (MTok):

| Model | Input | Output | Cache read |
|---|---|---|---|
| `claude-fable-5-1` | $10.00 | $50.00 | $0.25 |
| `claude-sonnet-5-5` | $2.00 | $10.00 | $0.20 |

Cache writes derive from the input rate: 1.25x for 5-minute writes and 2x for 1-hour writes. Cache reads use each model's own rate.

Take a hypothetical worker thread and price it as `claude-fable-5-1`:

| Usage field | Tokens | Rate per MTok | Cost |
|---|---|---|---|
| `input_tokens` | 40,000 | $10.00 | $0.40 |
| `cache_creation.ephemeral_5m_input_tokens` | 100,000 | $12.50 | $1.25 |
| `cache_creation.ephemeral_1h_input_tokens` | 20,000 | $20.00 | $0.40 |
| `cache_read_input_tokens` | 400,000 | $0.25 | $0.10 |
| `output_tokens` | 10,000 | $50.00 | $0.50 |

The counterfactual is $2.65. The first four rows add up to the thread's total input, 560,000 tokens.

In Python, where `p` holds one model's `input`, `output` and `cache_read` rates and `u` is the thread's `usage`:

```python
cache = u.cache_creation  # None on threads with no cache activity
cost = (
    u.input_tokens * p["input"]
    + (cache.ephemeral_5m_input_tokens if cache else 0) * p["input"] * 1.25
    + (cache.ephemeral_1h_input_tokens if cache else 0) * p["input"] * 2.0
    + u.cache_read_input_tokens * p["cache_read"]
    + u.output_tokens * p["output"]
) / 1e6
```

Summing this over every thread gives the team's all-frontier cost.